Five million input tokens are billed at $20 USD on Claude Opus 5.5 and at $40 USD after a migration, reflecting per-million input rates of $4 USD and $8 USD. Output doubles as well, from $20 USD to $40 USD per million tokens. Prompt cache reads stay at $0.20 USD per million tokens for this pair of models, though other models can differ. The higher input and output rates are the pricing of Claude Fable 5.2.